A mounted GitHub repository whose only skill is `packages/foo/.claude/skills/lint/SKILL.md` announces nothing when a Claude Managed Agents session begins. Running `cat` in bash on a file inside `packages/foo/` changes nothing, because only the built-in `read` tool sets off the lookup. After one `read` of a file in that directory tree, `lint` becomes available and remains so until the session ends. This is lazy discovery of nested repository skills, in the beta on Anthropic-hosted (`anthropic_cloud`) environments.